How does Java code say "use this model, answer this prompt, and limit the tokens to 1024"? Each instruction maps to one method in the Anthropic Java SDK. The limit is `.maxTokens(1024L)`, written with the `L` suffix of a long literal. The prompt is `.addUserMessage(...)`. The model choice is `.model(...)` with a `Model` constant. All three sit on the builder of `MessageCreateParams`, finished by `.build()`.

```java
MessageCreateParams params = MessageCreateParams.builder()
    .maxTokens(1024L)
    .addUserMessage("Explain recursion in one paragraph")
    .model(Model.CLAUDE_OPUS_5_6)
    .build();
```